**Custom tools, MCP tools and worker-run tools across providers**

Custom tools, MCP tools, and the tools that your workers run are available in self-hosted Claude Managed Agents with every inference provider, the service that answers the server's model calls. That covers all five `inference.provider` values: `anthropic`, `bedrock`, `vertex`, `foundry` and `gateway`. This sets them apart from the web tools `web_search` and `web_fetch`, which only some providers support.